Discovery responses that took 5 hours came to take 30 minutes, and drafts that needed 8 to 15 skilled hours per case came back in minutes. Those drafts were 16% more complete and missed fewer records. Firms that presented the full damages picture with cited evidence saw settlement offers climb 300%, and one national firm's lead case manager put demand output at three times what the firm had produced internally. All of these figures describe EvenUp's Claude-based platform for personal injury law, as reported in Anthropic's customer case study.